A game studio uses Claude for several jobs: quick character chatter, player support, quest logic checks and long investigations of balance problems. One reasoning depth can't serve them all.

With adaptive thinking, Claude determines per request whether to think, and the effort setting on Claude Platform shapes how readily and deeply it does so.

| Effort | Thinking behavior |
| --- | --- |
| `low` | As little as possible, skipped where speed matters most |
| `medium` | Moderate, can be skipped on routine questions |
| `high` | On most requests that gain from it, deep on complex ones |
| `xhigh` | Readier and deeper than `high`, for long exploration |
| `max` | Readiest and deepest, with length limited only by `max_tokens` |

The studio could try `low` for chatter, `medium` for support, `high` for quest checks and `xhigh` or `max` for balance investigations. None of the five levels guarantees a thinking block.